Dispossession, impairment of condition, or deprivation of use: these illustrate the actual damage that closes one three-element baseline in Anthropic's litigation-legal plugin. Before damage come the plaintiff's possessory interest in the chattel and the defendant's intentional interference with how the plaintiff uses or possesses it. The claim-chart skill draws the list from Restatement (Second) of Torts §§ 217 and 218, expects it to be confirmed against local law, and uses it as the template for trespass to chattels.